**Claude Managed Agents: ZDR and HIPAA side by side**

Claude Managed Agents (beta) has the same headline status for two data-handling programs, but the fine print differs.

| Program | Status | Exception |
| --- | --- | --- |
| Zero data retention (ZDR) | Not eligible | Self-hosted Managed Agents under Legacy ZDR |
| HIPAA | Not eligible | None |

The HIPAA status applies to all Managed Agents sub-features. Memory stores in self-hosted sandboxes are one of those sub-features, so they are not HIPAA eligible either.